**Q: I asked Claude for color-coding and formulas, but the spreadsheet showing in the chat looks plain. Did it ignore me?**

Check the file itself before concluding that. What appears in the chat is a preview, and the preview of a spreadsheet Claude creates shows only the basic structure. The formulas, color-coding and formatting are in the real spreadsheet file. Download it and open it to see the complete output, for example the green and yellow status cells or the automatic session counts in an event tracker. The downloaded file is also where you continue editing. If you open it and find totals typed in as fixed numbers, you can ask Claude to rebuild those parts with dynamic formulas.